# Design note: streaming chat on Claude Fable 5 with server-side fallback

**Context.** A chat interface streams replies from Claude Fable 5 through the Anthropic Python SDK. Fable 5's safety classifiers can block a turn, so the app uses server-side fallback, a beta feature on the Claude API and Claude Platform on AWS that retries blocked turns on Claude Opus 4.8.

```python
from anthropic import Anthropic

client = Anthropic()
messages = [{"role": "user", "content": "Hello, world"}]

with client.beta.messages.stream(
    model="claude-fable-5",
    max_tokens=1024,
    messages=messages,
    betas=["server-side-fallback-2026-06-01"],
    fallbacks=[{"model": "claude-opus-4-8", "max_tokens": 8192}],
) as stream:
    for event in stream:
        if (
            getattr(event, "type", None) == "content_block_start"
            and getattr(event.content_block, "type", None) == "fallback"
        ):
            fb = event.content_block
            fb = fb.model_dump() if hasattr(fb, "model_dump") else dict(fb)
            print(f"[switching: {fb['from']['model']} -> {fb['to']['model']}]")
    final = stream.get_final_message()
```

**Decision 1: never erase rendered text.** On a mid-stream block, the retry stays on the same stream. The partial output from Claude Fable 5 is kept, a `{"type": "fallback"}` block marks the boundary, and Claude Opus 4.8 continues from the partial. Since nothing streamed is discarded, the interface only appends.

**Decision 2: show the switch label only when an event arrives.** The label hangs on the `content_block_start` event with a `"fallback"` block. When the classifier blocks before any output, no fallback SSE event is sent and the first text the user sees already comes from Claude Opus 4.8, so that case gets no in-stream label.

**Decision 3: give the fallback attempt its own settings.** The entry above raises `max_tokens` to 8192 for the Opus 4.8 attempt alone. An entry may override `max_tokens`, `thinking`, `output_config` and `speed`. The last two need the same beta headers as their top-level counterparts. With the overrides merged in, the request has to be a correctly formatted direct request to the entry's model.